Deals that have gone cold, slipped or stalled are singled out in a Business Pulse report, and a week with none of them is recorded as "No deals flagged this week." The figures that precede that list are weighted pipeline and its change week over week, coverage of the monthly target, deals closed-won during the week, and newly created deals. Coverage is written as a ratio:

```markdown
- **Coverage vs. target**: {{RATIO}}x monthly target {{🟢|🟡|🔴}}
```

These items make up Pipeline in the output template for the business-pulse skill of Anthropic's Small Business plugin.